Vendors, vendor documents and vulnerability scanning providers each have an ADD tool named for them on one Claude marketplace listing. Those tools are `action__ADD_VENDORS`, `action__ADD_VENDOR_DOCUMENTS` and `action__ADD_VULNERABILITY_SCANNING_PROVIDERS`. The listing is for Sprinto, a plugin whose description covers vendor management together with audits, controls, risks, people, policies, tasks and evidence for authorized organization users.